**Q: I just joined a PE shop and someone told me Anthropic has something for getting ready for diligence calls. What is it?**

They probably mean dd-meeting-prep, a skill in the private-equity vertical plugin of Anthropic's GitHub repository anthropics/financial-services. In that repository, vertical plugins bundle skills, slash commands and data connectors by financial-services vertical. The dd-meeting-prep skill prepares a user for due diligence meetings, including management presentations, expert network calls, customer references and advisor sessions. It generates three kinds of material for the meeting: targeted question lists, benchmarks to reference and red flags to probe. The repository describes the output of its agents as draft analyst work product for review by a qualified professional, not as investment advice.